# The values `"not_used"` and `"unspecified"` on an SSO sign-in activity

A parser for successful single sign-on (SSO) records from the Compliance API endpoint `GET /v1/compliance/activities` meets one field that takes `"not_used"` or `"unspecified"`, may be `null`, and may be missing entirely. That field is `mfa_method`, on activities of type `sso_login_succeeded`. It should not be confused with `auth_method` on the same activity, which also accepts `"unspecified"` or `null` but has `"sso"` as its other value.